A freelance web developer, Tomás, wants a musician's camera feed to show up inside a custom lesson page built on the Zoom Video SDK, and he is unsure which call puts the picture on screen. The `build-zoom-video-sdk-app` skill in the partner-built Zoom plugin (anthropics/knowledge-work-plugins) says to use `attachVideo()` and not `renderVideo()`. The method hands back an element, and the app places that element in the DOM itself:

```javascript
import { VideoQuality } from '@zoom/videosdk';

await stream.startVideo();

const element = await stream.attachVideo(userId, VideoQuality.Video_360P);
container.appendChild(element);

// Detach when done
await stream.detachVideo(userId);
```

Here `stream` is the media stream obtained from `client.getMediaStream()` after joining, and `container` is the page element that holds the video. The camera starts first, `attachVideo()` follows, and `detachVideo()` removes the video once Tomás no longer needs it.